**When a network blocks or impersonates `api.anthropic.com`**

A proxy or web filter can reply instead of `api.anthropic.com`, for instance by serving a 403 block page. That's what to check for when Claude Desktop, configured through the Anthropic-hosted Enterprise Admin Console for Claude Desktop 3P, reports "Couldn’t load your organization’s configuration".

Lost access to the host needs a simpler repair, which is restoring it. Quitting and reopening the app triggers a new attempt at once, and otherwise the app tries again in the background. The message in this case reads "Can’t reach api.anthropic.com".